The `report_findings` tool determines the form in which subagent results come back in Anthropic's orchestration mode example for the Claude API. An orchestration mode is a session-level switch that, while on, makes splitting substantive tasks among parallel subagents the default. Subagents in the example receive this tool so that what they return is structured JSON instead of prose.